**Accepting only signed desktop extensions in Claude Desktop on 3P**

An administrator of a third-party (3P) Claude Desktop deployment can have the app refuse any desktop extension that lacks a trusted publisher's signature. The requirement carries a side effect: no plugin's `.mcpb` bundle runs, whether it is signed or not. A hook that relies on one of those stopped servers still fires but cannot perform its check, so by default the action proceeds. This behavior comes from setting `isDesktopExtensionSignatureRequired`, shown as "Require signed extensions", to `true`. The boolean defaults to `false` and dates from version 1.2581.0.